**`Input` in a Claude Code mod**

`Input` is the text field element that a Claude Code mod can draw in its interface. By default it holds one line, and it runs its `onSubmit` callback when the user presses Enter. This JavaScript draws a field for a title:

```javascript
const noop = () => {}

Input({
  key: 'title',
  label: 'Title',
  placeholder: 'Type a title and press Enter',
  value: '',
  submitLabel: 'save',
  onSubmit: noop,
})
```

Here `noop` is an empty function that stands in for the mod's own callback. Typed letters reach an `Input` once it has the keyboard focus.